The owner of a small design studio would like routine inquiries answered while he is in meetings, with replies going out on their own. He asks whether Claude in his Outlook can do that.

Claude for Outlook is not recommended for unattended sending. The add-in never sends mail or invites, and every draft lands unsent for his review. There is one route he should know about. Connectors, which are separate from the add-in's own access, can in some cases send. Claude asks for approval before each connector action, but after he selects the "Always allow" button for such a connector, Claude can send through it without asking. Certain actions still ask every time, such as sending mail through the Microsoft 365 connector. To keep control over outgoing messages, he approves connector actions one by one and sends drafts himself.